# Help desk tickets: reviewer permissions on an EFS bucket

These tickets come from a team that handles Transcripts and Safety Cases in its own Amazon S3 bucket, connected as customer-owned storage for Enterprise Frontier Safeguards (EFS), which is in beta. Each permission fix goes into the IAM policies of the team's own users, and nothing that Anthropic's setup file created needs editing.

**Ticket 1: a new reviewer can't open any file.** Her policy has S3 permissions only. Reading takes three grants: `s3:GetObject` under `transcripts/`, `review-cases/`, `review-responses/`, `review-summaries/`, and `review-notices/`; `s3:ListBucket` on the bucket, narrowed to those prefixes by an `s3:prefix` condition; and `kms:Decrypt` on the bucket's key. She was missing the last.

**Ticket 2: a request for access to the whole bucket.** Declined. S3 access shouldn't be granted for any prefix outside those five.

**Ticket 3: a lead needs to see an earlier version of a file.** The read grants don't cover that. Add `s3:GetObjectVersion` and `s3:ListBucketVersions`, limited to `transcripts/` and the four review prefixes in the same way.

**Ticket 4: uploading a response fails.** Writing requires `s3:PutObject` on `review-responses/*` and `kms:GenerateDataKey` on the key, in addition to the read grants.

**Ticket 5: an upload tool encrypts responses with a separate KMS key.** Change the tool to use the bucket's default encryption. Anthropic can't read a response that was written under another KMS key.